# Code review: a Kubernetes Deployment for Claude Code self-hosted runners

The change adds runners for a Claude Code self-hosted environment (public beta on Team and Enterprise plans), meaning processes in our network that run Claude Code cloud sessions. It follows the standard recipe: a Deployment named `claude-runner` in namespace `claude-runners`, 3 replicas, and the Secret `claude-runner-environment-secret` mounted read-only at `/etc/claude`. This is the excerpt under review:

```yaml
terminationGracePeriodSeconds: 90
containers:
  - name: runner
    args:
      - self-hosted-runner
      - --environment-secret-file
      - /etc/claude/environment-secret
      - --capacity
      - "4"
      - --base-dir
      - /workspace
    readinessProbe:
      httpGet:
        path: /healthz
        port: 8080
      initialDelaySeconds: 5
      periodSeconds: 10
    livenessProbe:
      httpGet:
        path: /healthz
        port: 8080
      initialDelaySeconds: 30
      periodSeconds: 30
```

**Missing `resources`.** The recipe leaves out CPU and memory values. Up to four sessions share this container, so please add a block sized for `--capacity 4`.

**What the probes prove.** `GET /healthz` is served on 8080 unless `--health-port` changes it. After startup it answers `200` as long as the process is alive, which means a stuck runner passes both probes. We need an alert on `last_poll_age_seconds` from `/metrics` to notice a runner that has stopped polling.

**Startup timing.** The health port stays silent until the runner has registered and completed its startup checks. With these values, Kubernetes restarts a runner that isn't serving within about 90 seconds. If pod events show liveness failures during startup, increase the liveness `initialDelaySeconds` or add a `startupProbe`.

**Process limit.** The description asks where to cap processes in this file. It can't be done in a Pod spec. The cgroup limit `pids.max` comes from `podPidsLimit` in the kubelet configuration of the runner nodes, counts threads along with processes, and is shared by all containers in one Pod.